Federated connections in Claude Tag, including the Google Cloud identity connection, work only in agent sessions, such as a Slack channel. A Google Cloud identity connection lets Claude exchange a short-lived identity token at a workload identity pool and call Google Cloud APIs without a stored service account key. A personal session, such as a direct message with `@Claude`, can't use the connection, so a test run there won't work. Run the test in a channel where the connection applies.